**Am I right that John Albert at Anthropic has Claude watching for no-shows and for new leads as two separate small skills?**

Yes. Albert, a business development rep at Anthropic, describes two lighter skills for his administrative workload in his August 7, 2026 article. He built the first to deal with meeting no-shows and prospects going dark: it watches Gmail and Google Calendar and notifies him when either happens, so he can follow up quickly. The second works through the team's CRM connector. It scans for all new leads and drafts a personalized first touch for them, and it runs on a schedule throughout the day so that leads aren't left waiting.